A factory's maintenance assistant worked during a trial on a developer's own network. Installed on the plant network, where the firewall denies outbound traffic unless a port is approved, the same stack never connects. The network team asks which port to open.

The answer for an MCP tunnel on Claude Platform, currently a research preview feature, is port 7844. The cloudflared component connects outbound to the tunnel edge, and a firewall that blocks outbound TCP/UDP on port 7844 to that edge is a common reason a tunnel won't connect. The firewall request should therefore name the outbound direction, port 7844, both TCP and UDP, and the tunnel edge as the destination.

Before filing it, the developer should check the cloudflared logs, which are the first stop for connection failures, and rule out the other common cause: a missing, expired or miscopied `TUNNEL_TOKEN`.